Unrecoverable session-creation errors pause a scheduled deployment in Claude Managed Agents (beta). The cron trigger records a failed deployment run and pauses the deployment. One such error is an agent that references an archived subagent, recorded as `error.type: "agent_archived_error"`. An archived environment or an archived vault has the same effect. The deployment carries the cause as well, since its `paused_reason.error.type` mirrors the `error.type` of the failed run.